Not every user starts a skill from the beginning, and not every user wants formal testing. With a draft already in hand, a user can move directly to evaluating and iterating on it. If the user says something like "I don't need to run a bunch of evaluations, just vibe with me", Claude can do that instead. Locating the user within the process and helping from there is the role assigned to Claude by `skill-creator`, the skill-building skill in Anthropic's anthropics/claude-plugins-official repository.